A cloud administrator at an energy company uses Claude through Claude Platform on AWS. A colleague handed her a script that halts an agent's recurring job using a bearer API key against `api.anthropic.com`, and what she has is AWS credentials.

On Claude Platform on AWS, the Pause Deployment endpoint of the Managed Agents beta is called with a SigV4-signed request to a regional host. A deployment is the configured agent instance being paused.

```bash
curl https://aws-external-anthropic.$AWS_REGION.api.aws/v1/deployments/$DEPLOYMENT_ID/pause \
    -X POST \
    -H 'anthropic-version: 2026-10-21' \
    -H 'anthropic-beta: managed-agents-2026-04-01' \
    --aws-sigv4 "aws:amz:$AWS_REGION:aws-external-anthropic" \
    --user "$AWS_ACCESS_KEY_ID:$AWS_SECRET_ACCESS_KEY" \
    -H "x-amz-security-token: $AWS_SESSION_TOKEN" \
    -H "anthropic-workspace-id: $ANTHROPIC_AWS_WORKSPACE_ID"
```

The region appears in both the hostname and the signing string. Her access key pair goes in `--user`, the session token in `x-amz-security-token`, and the workspace ID in the `anthropic-workspace-id` header.